**Which destinations miss only the 5.6 models' reasoning among recent Claude models?**

Reasoning written by Claude Opus 5.6 or Claude Sonnet 5.6 goes unread when a conversation moves to Claude Fable 5.2 or Claude Mythos 5.2. The request still succeeds, and the answer comes without that reasoning. Thinking blocks from the slightly older siblings fare better: those of Opus 5.5, Opus 5, Sonnet 5.5, and Haiku 5.5 all stay usable on the two 5.2 models, as do blocks from Fable and Mythos versions 5, 5.1, and 5.2. Send the whole conversation either way.